To find bugs in a pull request before a person sits down to review it, a team needs an automatic check that happens on each PR. The Claude Code integration that does this is named Code Review. It covers every pull request automatically, and its intended use is to catch bugs ahead of the human reviewer.